Agents whose history fills up with tool results benefit from prompt caching, and the Claude Cookbook's Python multi-agent latency notebook switches it on automatically for each request. Since the clock line goes at the tail of the conversation, the earlier content is normally still a cache hit on the next call. The parameter responsible is `cache_control={"type": "ephemeral"}`, passed at the top level of the Messages API call `client.messages.create`. That call also passes `model=MODEL`, `max_tokens=16000`, `system`, `tools`, `messages` and `output_config={"effort": EFFORT}`, plus `metadata={"user_id": USER_ID}` when a user ID exists.